The direct-application path to Enterprise Frontier Safeguards (EFS) applies to a platform serving Claude when Anthropic has told it that its customers apply to Anthropic themselves. On this path the platform gets no eligibility list, and it doesn't mark any customer as eligible. Two duties fall to the customers instead. Each one must hold their own bucket and key, and each one reviews their own Safety Cases.